A contractor inherits a sprawling billing application and needs to find every place where invoices get rounded. She worries that hunting through hundreds of files will fill up the conversation with her coding assistant before any fixing begins.

Claude Code 2.0.17 introduced a helper for this kind of job, the Explore subagent. Claude Code is Anthropic's agentic coding tool for the terminal, and Explore is a subagent within it whose task is searching through a codebase. It was introduced as powered by Haiku, in the same release that added Haiku 4.5 to the model selector. The stated purpose is to search efficiently in order to save context, which is exactly the resource the contractor is afraid of using up. The release note put it this way: "Powered by Haiku it'll search through your codebase efficiently to save context!"